Priya is building a scheduling assistant with Claude on Amazon Bedrock. Her code reads Claude's reply, finds the first request to run one of her functions, runs it and ignores the rest of the message. Now and then a user asks for two things at once and only one gets done.

Her code assumes one request per reply. Claude can natively run multiple tools at the same time. A tool is a function that the developer describes to Claude, and a tool use part is the piece of an assistant message in which Claude asks for a tool to be called. One assistant message can hold more than one tool use part, and each is a separate request. Priya's code should go through every tool use part in the message and run each requested call. Some versions of Claude send several requests together less often than expected, but any reply may contain them.